For a tractor-manual Q&A tool, the old harness recorded one overall score on the test split and nothing more: no confidence interval, no case count. The developer converting these results for Claude Platform's hillclimb report worries that placeholder zeros are needed to fill the gaps.

No placeholders are required. The hillclimb state schema (v2) describes a split's result with `SplitScore`:

```ts
{
  score:  number,
  ci_lo?: number,
  ci_hi?: number,
  n?:     number,
  significant?: boolean,
}
```

Only `score` lacks the `?` that marks a field optional, so `{ "score": 0.81 }` fits the shape. The interval bounds `ci_lo` and `ci_hi`, the count `n` and the flag `significant` can be added once the harness computes them. `significant` compares against the baseline, and setting it to `false` greys the score out with a "within noise" badge.